**No resource file exists for a session**

Looking for a file format that declares a Claude Managed Agents session, an uploaded file or a credential leads nowhere, because file-based syncing covers none of the three. A session is started directly, using agent and environment IDs taken from `claude-lock.json`:

```sh
ant beta:sessions create --agent "$AGENT_ID" --environment-id "$ENV_ID" --title "Task"
```

Uploads and credentials likewise go through their own commands or an SDK. All three fall outside what the Anthropic CLI's `ant apply` (2.18.0 or later) manages.